**Questions and answers: the webinar "Claude Code Best Practices: Power User Insights from Lightspeed Portfolio Companies"**

*Who offers it, and in what format?*
Anthropic offers it as an on-demand webinar. It is a technical session whose stated purpose is to present Anthropic's best practices for getting the most from Claude Code.

*Does it include demonstrations?*
Yes. Viewers see subagents, hooks and advanced workflows demonstrated live. Anthropic's description says that top technical leaders use them to 10x their productivity.

*Which listed topic is closest to those demonstrations?*
The first of the four, advanced Claude Code techniques, names two of the same features. Anthropic describes it as real implementations of subagents, hooks and multi-agent workflows from power users.

*Is there anything on measuring results?*
The second topic, ROI (return on investment) and workflow transformation, is described as covering quantified productivity gains along with before/after comparisons of development processes.

*Does the session address teams?*
Scaling adoption strategies, the third topic, concerns how senior engineers move their teams from individual contributor workflows to AI supervision.

*Where do the best practices from the field come from?*
Anthropic says that this fourth topic offers proven patterns from companies that spend $10k+/year on Claude Code.

*What are the four topics in brief?*
In Anthropic's order, they are advanced Claude Code techniques, ROI and workflow transformation, scaling adoption strategies, and best practices from the field.